Suppose an app built on Claude has to reply in under 10 s. That requirement is a hard product ceiling, and it should be stated up front, when the eval's grading is being planned. It tells the developer that latency belongs among the things to watch. The same reasoning covers refusals, cost, format adherence and the other measurements available beyond output quality: the product's needs determine the selection. The measurements chosen in this way are the eval's side-channel metrics.